Some people headed for a newly created organization in Claude for Government may not yet have brought over what they need from Claude for Government Web. When that is the case, the tenant administrator has a check to make while getting the organization (a workspace within the tenant) ready for use: confirm that the import from Claude for Government Web is enabled in it.